**Streaming with cache diagnostics: which event has the result?**

The `message_start` event carries the full `diagnostics` field. Cache diagnostics is the Claude API feature that compares a request with the previous one to explain prompt cache misses. In the Python SDK you can also read the result from the final message. Below, `client` is an `anthropic.Anthropic()` instance, and `r1` is the earlier response, whose request used the same `SYSTEM` prompt and included `diagnostics`:

```python
with client.beta.messages.stream(
    model="claude-opus-5-6",
    max_tokens=1024,
    cache_control={"type": "ephemeral"},
    system=SYSTEM,
    messages=[
        {"role": "user", "content": "Summarize section 1."},
        {"role": "assistant", "content": r1.content},
        {"role": "user", "content": "Now summarize section 2."},
    ],
    diagnostics={"previous_message_id": r1.id},
) as stream:
    for text in stream.text_stream:
        print(text, end="", flush=True)
    r2 = stream.get_final_message()

diagnostics = r2.diagnostics
```

After consuming `stream.text_stream`, call `stream.get_final_message()` and inspect `r2.diagnostics`.